Starting a new React project for a complex claude.ai artifact takes two shell commands. The first runs an initialization script with the desired project name, and the second enters the project's folder:

```bash
bash scripts/init-artifact.sh <project-name>
cd <project-name>
```

These commands make up Step 1, Initialize Project, in the Quick Start of web-artifacts-builder, a skill that Anthropic publishes in its anthropics/skills GitHub repository.